Two tools sit inside a slide-deck generator: a tiny one that picks a theme and a large one that writes every slide. The developer wants the slide text sent without delay and assumes this means maintaining a second stream parser.

One parser is enough. On the Claude Messages API, fine-grained tool streaming, turned on per user-defined tool with `eager_input_streaming: true` on a streaming request, uses the same accumulation contract as standard tool-use streaming. Both tools start an empty string at `content_block_start`, append each `partial_json` fragment from `input_json_delta` events, and parse at `content_block_stop`.

What changes is how far the result can be trusted. With fine-grained streaming the server sends fragments without validating them, so the joined string for the slide-writing tool might not be valid JSON. The shared parser therefore needs a guard around its parse step.